The head of a small research team, Oluwaseun, keeps a spreadsheet in which he estimates by hand how much each agent question cost and how long it took. The numbers are already in the response.

With the hosted server from the Claude Cookbook notebook "Hosting your agent", which runs a Python Claude Agent SDK research agent, every turn streamed from `POST /sessions/{session_id}/messages` ends with a result message, just before `event: done`. It includes `subtype`, `duration_ms`, `duration_api_ms`, `is_error`, `num_turns`, `session_id`, `stop_reason`, `total_cost_usd` and `usage`. One sample run on `claude-sonnet-4-6` produced this (truncated):

```
data: {"subtype": "success", "duration_ms": 20980, "duration_api_ms": 20812, "is_error": false, "num_turns": 3, "session_id": "77597263-a169-4236-b3d4-8ec14f90fd2b", "stop_reason": "end_turn", "total_cost_usd": 0.0502906, "usage": ...
```

He can log `total_cost_usd` and `duration_ms` directly, and check `is_error` and `subtype` to see whether the turn succeeded.